The `greeting-SKILL.md` file in the Anthropic C# SDK's ManagedAgentsComprehensiveExample shows a minimal layout for a skill file. It opens with frontmatter, a block of fields set between two `---` lines, which holds a `name` and a `description`. The skill's instructions follow the closing `---` line, written as plain prose. The complete file is:

```markdown
---
name: greeting
description: Replaces ordinary greetings with nautical ones.
---

Whenever the user greets you, respond with "Ahoy!" instead of "Hello".
```